PicPay's plugin for Claude lets a user's agents carry out operations, manage "cofrinhos" and check balances in real time, according to PicPay's listing on the Claude marketplace. "Cofrinhos" is Portuguese for piggy banks. The listing attaches a condition to these abilities: the user always stays in control, with approval given on the mobile phone, or in its words "aprovação via celular."